# The project record in the Compliance API

Claude's Compliance API exposes project metadata through the List projects endpoint, `GET /v1/compliance/apps/projects`. The endpoint supports filtering and returns projects oldest first, in ascending order of `created_at`. Projects arrive in the response's `data` array.

Each project object carries these fields:

| Field | Meaning |
|---|---|
| `id` | Project identifier |
| `name` | Project name |
| `created_at` | Creation timestamp |
| `updated_at` | Last update timestamp |
| `deleted_at` | When an end user deleted the project, or null |
| `href` | URL for viewing the project in claude.ai, or null |
| `is_coordinated` | True if the conversations are remote sessions, false if they are chats |
| `is_private` | Who can reach the project |
| `organization_uuid` | UUID of the organization the project belongs to |
| `user` | Creator information, or null |
| `organization_id` | Tagged organization ID, deprecated |

Visibility is a single boolean. With `is_private` false, every member of the organization can see the project. With `is_private` true, access is limited to the creator and specified collaborators.

The value of `is_coordinated` constrains three other fields. A project where it is true always reports `is_private` as true and `deleted_at` as null. Its `updated_at` advances only when the project's own record changes, so a message in one of its sessions leaves the timestamp where it was.

The `user` object describes the creator with two strings, a tagged `id` and an `email_address`. The whole object is null in two situations: the creator's account has been deleted, or the creator is no longer a member of an organization that the key may read.